The root-cause-capa skill in Claude for Manufacturing describes its job as the step between "we found a bad part" and "we fixed the reason." It calls this slow, expert work and gives a cause for the slowness: the evidence sits in four systems that nobody looks at together. Its response is to assemble that evidence on one verified timeline before proposing any candidate causes.